When business rules change after a module was transformed, the module may lag behind them; in the Code Modernization plugin the sign is a `TRANSFORMATION_NOTES.md` that predates `BUSINESS_RULES.md`. Other age comparisons have set remedies. Rerun the render step of `map` when `topology.json` is newer than `TOPOLOGY.html`. Rerun `brief` when `ASSESSMENT.md`, `topology.json` or `BUSINESS_RULES.md` is newer than the brief, or when an uplift's brief predates `DELTA_CATALOG.md` or lacks one, since its phase order was then decided without the version deltas. `modernize-status` makes these comparisons in its "Stale" step.